**Q: Staring at an empty PR description after `/claude-api hillclimb`. What exactly goes in the first line?**

Lead with the test split, meaning the held-out eval cases whose transcripts stayed closed while you iterated on your Claude app. The headline has four parts: the test score at baseline, the test score at the winning round, a confidence interval on each of those, and the delta between them. That delta is the result you are claiming.

Improvement on the train split, the cases you read to choose changes, is supporting detail and belongs further down. If the test delta is within noise of zero, say so and recommend not merging. If the run used no split at all, report the whole-set delta and label it directional.